An `X-Api-Key` or `Authorization` line placed in `ANTHROPIC_CUSTOM_HEADERS` can be left out of an API request from the latest Claude Platform `ant` CLI. The same request also ignores `ANTHROPIC_API_KEY` and `ANTHROPIC_AUTH_TOKEN`, which lets a saved profile be used in a shell that exports one of them. These rules hold as long as no key or token is piped to the command, and what triggers them is the `--profile` flag.